A team building a warehouse inventory assistant on VMs would rather not run an extra system service just to keep an identity token in a file. They want the application to fetch its own token and hold it in memory.

For Workload Identity Federation with Idira Secure Workload Access (SWA), the Anthropic SDK accepts a token provider. This is a function that fetches the JWT-SVID, the short-lived JWT carrying the workload's SPIFFE ID, from the SWA Agent. It replaces spiffe-helper and its token file, and the SDK calls it whenever a new Anthropic access token is needed.

Two limits apply. The provider depends on a third-party SPIFFE library, and the approach isn't available in every language. In Python, the library is installed with `pip install spiffe`, and the function is passed as `identity_token_provider` to `WorkloadIdentityCredentials`. The federation rule must match the workload's own SPIFFE ID.